**Runbook: disconnecting a Slack workspace from Claude Tag while read-only mode is on**

Disconnecting a Slack workspace takes some planning in an organization that has enabled Claude Tag read-only mode, the setting that blocks most manual changes to Claude Tag in claude.ai and Slack. The mode refuses the disconnect when a person attempts it in claude.ai, even an organization owner. The Claude Tag API (beta, Claude Enterprise organizations only) has no endpoint for it either, so scripts and Terraform can't do it in a person's place. The mode has to be switched off for the job.

1. **Book an organization owner.** No API endpoint reads or changes the mode, which means an owner has to handle it in claude.ai.
2. **Switch the mode off.** The owner opens the **Advanced** tab of Claude Tag's **Slack** page (https://claude.ai/admin-settings/claude-tag/channels/slack?scopeTab=advanced) and turns off **API / Terraform read-only mode**.
3. **Disconnect the workspace** in claude.ai.
4. **Switch the mode on again** on the same tab. Until an owner does so, the mode refuses nothing at all.
5. **Confirm the state by looking at that tab**, since a script can't query it.
6. **Run the pipeline**, meaning the scripts or Terraform configuration that call the Claude Tag API, to set your values again.

Step 6 covers the open window between steps 2 and 4. If your pipeline had turned Claude off in a channel and someone turned it on in claude.ai during that window, the manual change stands until the pipeline sets that value again.

The same sequence applies to any other change that read-only mode refuses and the API can't make.